"Five times the window, so five times the text," reasons the developer of a film-archive research tool who is leaving the 200K-token Claude Opus 4.5 for a current model with a 1M-token context window. The screenplays that he loads fill the window sooner than he calculated.

The cause is the tokenizer, which splits text into tokens. The current one arrived with Claude Opus 4.7 and fits fewer words per token. On it, 1M tokens is roughly 555k words or 2.5M Unicode characters. Models before Claude Opus 4.7, including Claude Opus 4.5, fit about 750k words in 1M tokens.

In words, his capacity rises from roughly 150k on Claude Opus 4.5 to about 555k, which is less than fourfold. His loader should budget against 555k words or 2.5M characters on the current tokenizer, since the 750k figure applies only to the earlier models.